Claude Tag acknowledges a request by reacting to the message and posting a short note that it has started. It then keeps working without the requester. When the task runs in a workspace channel, anyone in that channel can jump in to add context or adjust Claude's plan. Everything stays in the thread, so anyone can pick up where the requester left off.